**Reading a raw-schema Claude response as a `serde_json::Value`**

A schema sent to the Claude API as plain JSON does not come from a Rust type, so a general JSON value is a suitable place for the structured output that Claude returns under it. `Value` from `serde_json` fills that role. One call on the response does the parsing in the Claude Rust SDK: `response.parse_output()?`. For a contact-extraction schema, the printed value matches the comment.

```rust
// response is the result of client.messages().create(params).await?
let contact: Value = response.parse_output()?;
println!("{contact:#}");
// {
//   "name": "John Smith",
//   "email": "john@example.com",
//   "plan_interest": "Enterprise",
//   "demo_requested": true
// }
```